**Q: A colleague says we shouldn't write a validation pattern or assume a fixed length for the skill IDs that `anthropic_skills` returns. Is that correct?**

Your colleague is correct. In the Anthropic Terraform provider, each entry in the `items` list of the `anthropic_skills` data source has an `id`, a read-only String that is the unique identifier for the skill. The provider's reference warns: "The format and length of IDs may change over time." A pattern or length check built around the IDs you see today could therefore stop matching later. Use `id` to tell one skill from another and pass the value along as it is, without relying on how it looks or how long it is.